**A TypeScript client with no credential of its own**

*Our proxy injects the Claude API credential, so the Anthropic TypeScript client holds none. We've always declared that with `"X-Api-Key": null` in `defaultHeaders`. Can that stay in v1?*

It has to change. In v0 of `@anthropic-ai/sdk`, either `"X-Api-Key": null` or `Authorization: null` told the client that it had no credential because the proxy supplies one. Version 1, the release for Claude API version `2026-10-21`, recognizes just `Authorization: null` for this purpose:

```typescript
const client = new Anthropic({
  defaultHeaders: { Authorization: null }
});
```

`Authorization` is also the header in which v1 sends an API key, as `Authorization: Bearer <key>`.